**Working out why an agent loop stopped**

A Claude Agent SDK run can end in five ways, each with its own label. Running out of turns under `maxTurns` gives `error_max_turns`, and reaching `maxBudgetUsd` gives `error_max_budget_usd`. An interrupting error, a cancelled request for instance, gives `error_during_execution`. Exhausting structured output retries, through failed validation on every attempt or a model fallback that retracted the completed output without a successful retry, gives `error_max_structured_output_retries`. The remaining label, `success`, says only that the loop ended, so also check `is_error` and `stop_reason`. Both SDKs report the label in the `subtype` field of `ResultMessage`.